A screenwriting tool shows Claude's scene drafts as they are produced. Its Go developer has been writing a watchdog goroutine that kills any response that goes silent partway, and also wants one internal job to wait through silence indefinitely.

The Anthropic Go SDK already watches for silence. Once a stream from the Claude API has started, it fails by default after 5 minutes without data. This idle limit measures the gap in data, not the stream's total length. `option.WithStreamIdleTimeout()` changes it, and the option works either on the client or on a single request. Passing `0` removes the limit, which suits the internal job:

```go
client := anthropic.NewClient(
	option.WithStreamIdleTimeout(0), // no idle limit
)
```

The interactive editor can keep the 5-minute default or pass its own value, which makes the home-made watchdog unnecessary.